Claude Code's built-in safety check has two roles in Auto mode on a Claude Desktop LLM gateway deployment until it ends on February 16, 2027. It reviews actions on devices where the model provider's review is off, and it can take over when the provider's verdict on an action doesn't arrive. The check sends requests of its own through the gateway, and the organization pays for them like the rest of its usage.